When a customer links its Claude organization to your app in Claude Platform OAuth, which is a beta service, the link needs a counterpart on your side. That counterpart is a record held in your Claude organization rather than the customer's, and it represents the customer. Its name is user profile. The tie between the customer's organization and this record is the customer's connection.